Before investing time in a full integration, a consultant named Ingrid wants a one-line terminal check that she can read her client's list of automation identities. She has curl and nothing else installed for HTTP work.

The Claude API's List Service Accounts endpoint can be called this way:

```bash
curl https://api.anthropic.com/v1/organizations/service_accounts \
    -H 'anthropic-version: 2026-10-21' \
    -H "Authorization: Bearer $ANTHROPIC_API_KEY"
```

The variable name can mislead. Although it reads `ANTHROPIC_API_KEY`, the Bearer credential has to be an OAuth access token with the `org:admin` scope, and an Admin API key is not accepted. Such a token comes from `ant auth login --scope org:admin` or from a workload identity federation rule. A successful call returns status 200 with the service accounts of the caller's organization in `data`, newest first.